The string `managed-agents-2026-04-01` is a beta header value on Claude Platform. A raw HTTP request carries it as `anthropic-beta: managed-agents-2026-04-01`, while the SDK and the `ant` CLI set the header automatically. The product that this value identifies is Claude Managed Agents, the managed harness for running Claude as an autonomous agent, and each request to its endpoints needs a beta header because the product is in beta.